The stream accumulators in the Claude SDKs copy the `message_delta` fields by hand, and a field they miss is dropped quietly. That hand-written list therefore needs a tripwire test, a check that catches the generated type changing without the list. The CLAUDE.md file of anthropics/anthropic-sdk-typescript gives the order of work when codegen adds a field: handle it for stable and for beta, then update the tripwire.